Supplier bids reach a buyer in several forms: PDFs, emails, spreadsheets and pasted text. To keep what each supplier actually said intact, Claude is instructed to turn each response into its own supplier bid record, attach a `source_ref` to every value, and leave the supplier's statements as they were given. That instruction, summed up as "Map, never normalise", is step 11 of the supplier-quote-request skill in the Claude for Manufacturing plugin.